**Telling whether a host or port list was cut in a Claude Tag event**

*We've run Activity Feed ingestion for a while, and one Claude Tag domain entry has a long host list. The event seems to show fewer hosts than we configured. How can our code detect an incomplete list?*

Two flags report it. In `ccr_agent_proxy_rule_created` and `ccr_agent_proxy_rule_updated`, `hosts_truncated` is `true` when a long list of hosts was cut, and `ports_truncated` is `true` when a long list of ports was cut.

Check them before you compare an event with the previous one that has the same `rule_id`. When `hosts_truncated` is `true`, `hosts` is only part of the list, so a missing host doesn't prove that someone removed it. A Bundle credential's rule events carry both flags as well. The Claude Tag API is in beta and available only to Claude Enterprise organizations.